**Q: My long-running MCP job died partway through. Where do I find out why?**

Call `tasks/get` for the task. In the Model Context Protocol's Tasks proposal, SEP-1686 (created 2025-10-20), a task moves to `failed` status when the underlying request fails during execution, and the `tasks/get` response SHOULD include an `error` string describing what went wrong. It arrives as a normal JSON-RPC `result`, not as a JSON-RPC error object:

```json
{
  "jsonrpc": "2.0",
  "id": 4,
  "result": {
    "taskId": "786512e2-9e0d-44bd-8f29-789f320fe840",
    "status": "failed",
    "keepAlive": 30000,
    "error": "Tool execution failed: API rate limit exceeded"
  }
}
```

The `error` field is optional, so handle its absence. SEP-1686 is a historical record of the experimental tasks feature in the `2025-11-25` specification.